The Admin API is one way to turn on Enterprise Frontier Safeguards (EFS) on Claude Platform. If you took that route and your application has no approved user profile, two steps follow on the whole-application path, where a single profile covers the application. Create an `application` user profile, and request EFS approval for it. These are the same steps that apply when the Claude Console never asked about your end users.